**Q: Build time versus time saved on Austin Lau's Figma plugin?**

Building it took about 45 minutes to an hour. Lau, a growth marketer at Anthropic, made the plugin with Claude Code to generate ad variations, a task that had meant endless copying, pasting and switching between Figma and Google Docs. According to Anthropic's January 2026 article about his workflows, the plugin saved him nearly 30 minutes each time he updated a large batch of creatives across multiple aspect ratios. That figure is a saving per large batch update.